**Changing `effort` for a round**

Say the next experiment on a Claude-powered app is a different `effort` setting instead of a prompt edit. The worst result is a config error that the eval runner quietly turns into retries or zero scores while working through every case. An immediate, visible validation error costs far less. So one case goes first, to check acceptance and, if the response exposes the value, its echo. The `/claude-api hillclimb` loop calls this premise-probing, and it applies to model parameters, tool configs and anything else validated server-side at create or call time.